When a ski resort stopped using a snow-report provider, its developer deleted the provider's token from the vault that the resort's agents use and considered the matter closed. Now the team is restoring a self-hosted Claude Managed Agents backup taken before that deletion.

The token comes back with the backup. A restored database holds the secrets that existed when the backup was taken, and the server can use them as soon as it starts. The remedy lies outside the deployment: revoke the earlier credential at the service that issued it, here the snow-report provider.

The same applies to replaced credentials. For any vault credential that was replaced or removed since the backup, revoke the earlier one at its issuer. This stage follows the database swap and comes before the old server is started, on both Kubernetes and Docker Compose.